Holly Li, product manager for Figma Make, used her own work to illustrate the speed of the Claude-powered tool. She said in Anthropic's case study that she prototyped a new product flow with Figma Make in five minutes. Before, according to Li, doing that alone as a product manager, without design and engineering support, would have been "literally impossible."